**Any runtime version floors I should check before rolling out Anthropic's MCP conversion helpers across our Python and JVM fleets?**

Check both. The client-side MCP helpers, which convert Model Context Protocol (MCP) types to Claude API types, carry a minimum language version in two Anthropic SDKs. In Python, they come in the `mcp` extra (`pip install "anthropic[mcp]"`), and that extra requires Python 3.10 or later. In Java, they come in the separate `anthropic-java-mcp` artifact, which requires Java 17 or later. The Java floor is easy to miss because the base `anthropic-java` SDK supports Java 8, so a JVM that runs the base SDK may still be too old for the helper artifact.